Users enlarge and dismiss an MCP App in Claude through controls that come from different places. Dismissing full screen mode is handled by a close button in the native header bar. Enlarging relies on a fullscreen button that the app has to supply. On web and desktop, an inline app supporting `fullscreen` also gets Claude's expand button above it, but only where the side panel, the area beside the conversation, is available.